**Handing over latency work so each edit can be judged**

If a retry adjustment and a reordered prompt arrive in one patch, nobody can say which of them shortened the wait on a Claude API workload. Splitting them keeps each effect distinguishable, which is the reason latency changes come as one diff per change, left uncommitted until the user agrees. The reviewer also needs an account of the work. The report's final sections supply it by showing where the time goes, listing the options tried with the outcome of each, and naming what remains along with the next step.